Two identical tickets opened for a single bug report is the kind of result a ticket-creating tool can produce under dynamic workflows, the Claude Managed Agents (beta) feature in which an agent writes a program that runs many agents. One execution of that program, called a workflow run, may assign the same work to several threads. A tool that first checks whether the ticket already exists avoids the duplicate. This is the requirement that such tools be safe to call twice.